A data analyst on her company's Claude Team plan overhears a coworker mention having a Premium seat and wonders whether hers is Premium or Standard. She clicks through every menu she can find and sees nothing about it.

The information isn't shown to her role. On Claude Team and Enterprise plans, seat types are visible only to Admins and above. A member who isn't an Admin, Owner, or Primary Owner can't view even their own seat type in Claude.

The way to find out is to ask an Owner or Admin in the organization. That person opens Organization settings > Members, finds the analyst's row, and reads the Tier column, which is where the seat type is listed.